"Parent organization" and "child organization" are the two terms used throughout Claude centralized management, a beta feature on Enterprise plans. The parent organization represents the company and its commercial relationship with Anthropic. Company-wide settings live there, including identity providers, domain verification and, where applicable, the Business Associate Agreement (BAA). A child organization is an individual Claude organization under the parent. Examples are a Claude Enterprise organization, a Team plan, or a Claude Platform organization bought directly from Anthropic.